A solo developer who builds a birdwatching app sees two new model names, Claude Fable 5.2 and Claude Mythos 5.2, and assumes the second is a stronger tier that would write better species notes. She adds "get Mythos access" to her launch checklist.

She can cross that item off. Claude Mythos 5.2 offers the same capabilities as Claude Fable 5.2, so it would bring nothing extra to species notes. What separates the two is who can use them. Claude Mythos 5.2 is offered only to organizations verified through one of two Anthropic programs: the Cyber Verification Program, for legitimate security work, or the Life Sciences Verification Program, for life sciences work on the Claude API. Since her one-person business has gone through neither verification, Claude Fable 5.2 is the model to build on.